**Still learning Claude Managed Agents. We turned on async tools, and I thought an interrupt only cut off the agent's reply. Does it touch the tool work too?**

Yes, it reaches further than the reply. In a session with async tools, the agent calls its tools from scripts that it writes. When you send a `user.interrupt` event, the unfinished scripts on the threads that the interrupt reaches are ended as well, and their tool calls are closed.

Keep this in mind if a person approves custom tool calls in your app. A call can close through an interrupt while someone is still deciding, and a simple handler would run the tool anyway. Workflow runs behave differently: an interrupt ends none of the open ones. Managed Agents is in beta.